Anthropic's knowledge-work-plugins sales plugin has a way to handle each task when nothing is connected. It summarizes calls from pasted notes or a transcript, and it reviews pipeline and forecasts from an uploaded pipeline export. Account research and outreach drafts rely on web search and the user's context. Call prep starts from the user's description of the meeting. For CRM updates, the user gets a checklist to apply by hand, and for booking meetings, a draft invite to send themselves.